The Buffer plugin for Claude connects Claude to Buffer, a tool for planning, scheduling and analyzing social media posts. Once the connection is in place, a user can ask Claude to convert existing material into posts for each channel in the Buffer account. Buffer's Claude Marketplace listing names four kinds of starting material for this: notes, docs, blog posts and meeting transcripts.